Before an agent's output reaches a client or is filed, people at the firm check it and sign off on it. Anthropic puts it to firms this way: "Your team reviews and approves the work before it goes to a client or gets filed." The statement describes the ten ready-to-run agent templates for financial services that Anthropic announced in the Claude changelog on May 5, 2026.